**I have a huge pile of prompts to run through Claude and nobody is waiting on the answers. Is there a cheaper way than calling the API once per prompt?**

Yes, use the Message Batches API, which is Claude Platform's batch processing feature. You submit many Messages API requests together, and the system works through them asynchronously, meaning the responses are collected later and are not returned on the spot. Usage is charged at 50 percent of standard API prices, and throughput goes up as well. What you give up is immediacy: most batches finish in less than 1 hour, and you poll for the batch status and then retrieve the results.